Participants in a weight management program were asking certain questions anonymously that they would not put to a person. That unexpected pattern suggested an opening for an AI coach, and it came to light before Wonda, the Claude-powered coaching layer, had been built. What revealed it was the Zendesk bot that the digital health company Wondr Health already had running.